**Q: Someone sent requests to our IAM roles with the wrong external ID right after I clicked Test setup. A teammate says we should loosen the roles so that these go through. Correct?**

Leave the roles alone. With customer-owned storage on Amazon S3 for Enterprise Frontier Safeguards (beta), **Test setup** and Anthropic's daily bucket check both send requests in which the external ID or the source identity (the label naming the kind of work) is missing or wrong. Your roles must refuse those requests, so the refusals are expected.

One kind of refusal does deserve attention: a request that has your external ID and a source identity that the role accepts, and is refused anyway. That isn't expected, and it might mean that an AWS organization policy blocks Anthropic.